Priya is building a desktop client that loads a long tool catalog from a Model Context Protocol (MCP) server in several chunks. She plans to stitch the chunks into one object and store it as a single saved entry, but she isn't sure this matches the protocol.

The caching model in the MCP specification (version 2026-07-28) works at a finer grain. When a list result such as `tools/list` is paginated, each page is an independently cacheable response, consistent with how HTTP `Cache-Control` treats paginated resources. A cached response is identified by the request method together with the parameters that affect the result, and for paginated lists that includes the `cursor`, the parameter that selects a page. Priya therefore stores one cache entry per page, keyed by method and cursor. Her client MUST NOT serve a cached page for a request whose method or parameters differ.